**I'm writing a short do's-and-don'ts note for our team before we roll out Cowork. What should people do to stay safe from prompt injection?**

Four habits belong in the note for Claude Cowork users:

- Don't give Claude access to files that contain sensitive information.
- Keep an eye on what Claude does and look out for suspicious actions.
- Restrict browser and web access to sources you trust.
- Report suspicious behavior right away.

It's worth explaining why, too. Cowork is agentic and can reach the internet, and although Anthropic uses safeguards such as model training and content classifiers, prompt injection attacks remain possible.